**What rolling back means in self-hosted Claude Managed Agents**

Self-hosted Claude Managed Agents is available on request, and the request goes to your Anthropic account team. A team that runs it upgrades from one release to another, and an upgrade occasionally introduces a problem that the team can't fix. Rolling back is the return from the new release to the old release, the one in use beforehand. A failed upgrade is a different situation: it should be troubleshot first, since completing it might still be possible.

The database shapes the whole procedure. An upgrade's migration runs in one direction only, which leaves two ways back. A *redeploy* runs the old release on the migrated database. It works when the old release accepts that database, and it preserves every record. A *restore* brings back the backup. It is the method for an old release that refuses the migrated database, and it costs everything written since the backup started.

Some preparation happens before either method, while the new release is still available. The `CHANGELOG.md` file in the new archive lists extra work for going back from each release. Settings added since the upgrade have rollback steps of their own, and certain ones, such as TLS for the egress gateway, must be undone while the new release is running. Write down what you undo.

Deployments that use workload authorization grants have one more task at this stage. A rollback can lose the credentials for those grants or bring back access that had been removed, so the rollback rules for grants should be read before proceeding.